The assumption table template in the dcf-model skill, from Anthropic's anthropics/financial-services repository, gives each Bear, Base and Bull scenario block four data rows. Revenue Growth (%) and EBIT Margin (%) have a value for every year from FY1 to FY5. Terminal Growth and WACC (weighted average cost of capital, the discount rate) each have a single value. The Bear block of the template reads:

```csv
BEAR CASE ASSUMPTIONS (section header - merge across columns A:G)
Assumption,FY1,FY2,FY3,FY4,FY5
Revenue Growth (%),X%,X%,X%,X%,X%
EBIT Margin (%),X%,X%,X%,X%,X%
Terminal Growth,X%,,,,
WACC,X%,,,,
```